**Q: How can my MCP gateway verify which agent is calling it from self-hosted Claude Managed Agents? Do I share a secret with it?**

The check relies on public keys. With the agent identity feature, your Managed Agents server signs a short-lived JSON Web Token (JWT) that names the agent and sends it along with that agent's MCP calls. The receiver, meaning your gateway or an MCP server, checks the token against public keys that you publish. It can then give each agent its own access.

Order matters during rollout. Configure the gateway to accept an agent's tokens first, and only then have the agent start sending them. In the opposite order, the agent's calls can fail.